About 30 designs of 50 to 120 residues make up the panel delivered by a run of Anthropic's miniprotein binder skill for Claude Code. No design is scored by one predictor alone: at least two structure-prediction programs supply interface-confidence scores, and a check records whether they agree on the pose. A sequence, a modelled complex, a structural-cluster label, and the targeted site with the reasoning behind it are also attached to each one. The skill that generates this de novo panel is `binder-gauntlet`.